**Q: I'm reading through anthropics/k12-teacher-skills for the first time. When the lesson-planning skill reaches the output stage of an English lesson, what does it record about the subject and the standard?**

That stage is Step 5 (Output) of SKILL.md in `k12-lesson-plan-creation`. There the skill's ELA reference tells Claude to do two things in `lesson.json`: register the ELA content under `shared` and compose the `documents[]` array.

For the subject, `shared.subject` is set to `"ELA"`. For the standard, two fields are used, `shared.standard_code` and `shared.standard_text`, and they carry the CCSS-ELA standard verbatim, so the wording is copied exactly instead of paraphrased.